**Running a desktop task without writing the agent loop**

You can leave the agentic loop to the Claude Python SDK and supply just three things: a model such as `claude-opus-5-6`, the task message, and an instance of your computer toolset driver (a beta feature). If the driver has `type` or `key` enabled, construct it with `confirm`, which can see the tool's name in `context.member`. In the code, `MyDesktop`, `display`, and `ask_user` are yours, and the helper doing the looping is `client.beta.messages.tool_runner`.

```python
client = Anthropic()
with MyDesktop(
    display,
    confirm=lambda context: ask_user(f"Run {context.member}?"),
) as desktop:
    runner = client.beta.messages.tool_runner(
        model="claude-opus-5-6",
        max_tokens=1024,
        tools=[desktop],
        messages=[{"role": "user", "content": "Open the text editor."}],
    )
    for message in runner:
        print(message)
```